A newsroom runs several MCP tunnel installs for Claude Enterprise across two clusters and a standalone host. One tunnel, serving an archive-search MCP server, was compromised, archived and stopped. The engineer plans to reinstall on top of what's there to save time, and has a terminal open on whichever cluster was used last.

Two things need to change in that plan. The compromised tunnel's stored credentials are deleted first, so that a new install doesn't use the old certificate authority (CA) again. The deletion also has to target the right install, using that install's own cluster context, name, and directory. Helm commands assume the name `mcp-tunnel`, so an install with another name uses that name in its place. On Docker Compose, the target is the `data/` directory of that particular install, given by its full path.